Acknowledging the risks of a research idea during a presentation strengthens the case for it rather than weakening it, and the aim for any project is understood, quantified, manageable risk instead of none at all. Both claims belong to Risk Assessment and Assumption Analysis, Skill 2 of the scientific-problem-selection skill in Anthropic's bio-research plugin. The skill files the first under the heading "Be Candid About Risk" and the second under "No Risk, No Interest."